**Billing errors and external key events in Ruby**

Handling a reached contract spend limit on messages, unauthorized user profile billing, or a linked billing refusal in Ruby draws on error codes that arrived on 2026-11-17. The first two are named `contract_spend_limit_reached` and `user_profile_billing_not_authorized`. Webhook events for an external key failing and recovering shipped on that date too, as did support, in beta only, for the `billing_policy` request parameter. The release containing all of them was version 2.10.0 of the Anthropic Ruby SDK.